**Q: Our staff use Claude chat and Cowork on Claude for Enterprise. Do I need to switch on retention before they can use covered models?**

No. Claude chat and Cowork used through Claude for Enterprise already run with standard retention, so your team gets access to covered models as they become available. Covered models are Mythos-class models and future models with similar capabilities that Anthropic designates, and their prompts and outputs are retained for 30 days.

Two nearby setups work differently. Claude Code with zero data retention in Claude Enterprise needs its retention setting changed, and Cowork accessed through Amazon Bedrock or Google Cloud's Agent Platform follows the cloud environment's retention setting.